**Q: Am I right that some devices, like phones running Safari, can't be counted on to show several Zoom videos at once?**

Correct. The Zoom Video SDK for Web has a check for this, `isSupportMultipleVideos()`, and the Zoom plugin's web reference in anthropics/knowledge-work-plugins names mobile Safari and lower-end devices as cases where it returns false. Its advice is to have the app degrade gracefully in that situation rather than assume multiple videos are available. The method is called on the media stream, which you obtain after joining:

```javascript
const stream = client.getMediaStream();
const multipleVideosSupported = stream.isSupportMultipleVideos();
```